When a new skill version is uploaded to the Claude API, the URL itself says which skill the version belongs to. A string such as `skill_01JAbcdefghijklmnopqrstuvw` goes into the path of the beta Create Skill Version method, `POST /v1/skills/{skill_id}/versions`. That example is no guarantee of shape, because IDs may take a different format or length in the future. This unique identifier is the `skill_id` path parameter, and the endpoint has no other path parameter.